**An encryption key failure can silence a webhook endpoint**

If the default workspace's encryption key encrypts the name, description, or signing secret of a Claude API organization webhook endpoint (beta), a failure of that key can cost the endpoint every event until the key works again. A same-day wave of customer-owned storage failures across several organizations, yours among them, might likewise mean no `external_storage.failed`, no `external_storage.recovered` and no emails. The bucket's Admin API record helps in both cases. It is up to date during the key failure and usually `false` in the multi-organization case, and the field is `status.healthy`.